Suppose a prompt tweak makes a Claude Managed Agents (beta) agent perform worse and the team wants to go back, or it wants to compare two variants side by side, or add a tool while sessions are still active. Each of these depends on reusing one agent whose changes are recorded as versions. Code that makes a new agent with `agents.create()` for each run gets none of these benefits of agent versioning.